Fix the key, or fix access to the service that holds it: a Claude Platform workspace with key-related request failures needs one or the other. For an unreachable key management service, the remedy is restored access to that service. For a key that someone revoked or disabled, re-enable it or give Anthropic access to it again. The key meant here is the workspace's customer-managed key (CMEK), which Anthropic uses to encrypt your data.